After a website or dashboard has been published, it may need new content, a different design or a return to an earlier version. Its owner may also want to share a preview, decide who can open it, or connect their own domain. Each of these is handled through chat in the Spacefast plugin for Claude, according to the plugin's marketplace listing.